The address of an MCP server listed on a Claude Managed Agents agent is a Sensitive String in the public beta Anthropic Terraform provider. It sits next to the server's `name`, also a String, inside a nested attribute that is itself called `url`, so the word appears twice in the path. The full schema path in the `anthropic_beta_agents` data source is `items.mcp_servers.url`, and the address of one server is referenced like this:

```hcl
data.anthropic_beta_agents.agents.items[0].mcp_servers[0].url.url
```